### Generic login prompts on older Claude Code versions behind a gateway

On older Claude Code builds, a user signed in through a Claude apps gateway could be told `Please run /login` or `Failed to authenticate`, sign in again, and still be refused. That happened when the underlying response was a 403, a refusal by the gateway or its upstream that a fresh login doesn't change. Those generic texts were what releases before v2.1.273 displayed for a gateway 403, in place of the specific error `Gateway refused the request`.